**Interface specification: the waiting state of a streaming chat client for Claude Sonnet 5.6**

This specification covers what a chat client shows, and what its connection does, between sending a streaming Claude API request and receiving the answer. The same rules apply to Claude Opus 5.6.

**1. Do not wait for live reasoning text.** Both models deliver a thinking summary only once the reasoning it describes is finished. No request option moves it earlier. The client must treat a late summary as normal and leave the stream connected.

**2. Choose a waiting indicator.**

| The user should see | Request | Status |
|---|---|---|
| That work is advancing | a streamed estimated token count | beta |
| What Claude is working on | thinking titles instead of summaries | beta |

Titles are requested by setting `display` to `"titles"` in the `thinking` parameter. They reach streaming requests only, and a thinking block may arrive without one, so the title area needs a fallback such as a plain spinner.

**3. Survive long reasoning.** A stream can time out while Claude thinks. The client, and any proxy in front of it, must either restart its timer each time an event arrives or use a longer timeout. Counting only answer text as activity does not meet this rule; every event resets the clock.

**4. Fill the gaps in agent mode.** When the chat runs tools, the screen can look idle between one tool call and the next. On models that write progress updates (notes between tool calls), those notes are returned as thinking blocks, and by default those blocks contain no text. The client must show progress updates so that the agent does not appear silent.